Since there is no way back after HIPAA readiness is enabled on Claude Platform on AWS, the checking has to happen first. An organization looks at the feature eligibility table and at the list of things HIPAA readiness does not cover. For the requirements, the covered features and the questions to settle with its Anthropic account representative, it turns to trust.anthropic.com/resources, where Anthropic publishes the HIPAA Implementation Guide.